Before approving a suggested data fix, a maintenance planner asks what he is actually agreeing to. A line saying "records can be corrected" would not be enough for him to decide.

Pages produced by the Claude for Manufacturing plugin answer with a proposal block, the panel used when a skill proposes a correction it will not apply without approval. The plugin's house style, `shared/artifact-style.md`, says the proposal shows four things:

1. What was found.
2. What the fix would do.
3. How many records it affects.
4. What it would change them to.

All four are visible on the page as well as in chat. The planner therefore sees the problem, the action, the scale and the resulting values before he says yes, and the correction stays unapplied until he approves it.